**Project leads filled in a sheet with links to their classic claude.ai projects. Can I parse the IDs out of those links for tagging?**

Those links won't give you what you need. A classic project, the kind that bundles chats, has an ID beginning with `claude_proj_`, and the identifier in its claude.ai URL is a different one. Project tag requests in the Claude Enterprise Admin API (beta) take the `claude_proj_` form. Three places supply it: a CSV export in claude.ai, the Analytics API, and the Compliance API. If you choose the Analytics API, your Enterprise Admin API key needs the `read:analytics` scope, which can't be added to a key after creation.